A support-tooling team runs two jobs through the Python Claude Agent SDK: sorting incoming tickets into queues and diagnosing tricky failures from logs. They have been adding phrases like "think harder" to the second prompt and want a proper setting instead.

The `effort` field on `ClaudeAgentOptions` controls thinking depth. Version 0.1.36 of the Python SDK added it with four supported values: `"low"`, `"medium"`, `"high"` and `"max"`. Because it is part of the options object, each job can carry its own level:

```python
triage_options = ClaudeAgentOptions(effort="low")
diagnosis_options = ClaudeAgentOptions(effort="max")
```

The ticket sorter runs at the lowest of the four levels and the log diagnosis at the highest. The team needs version 0.1.36 or later, since that release introduced the field.